Clio, Anthropic's privacy-preserving analysis system, implements aggregation thresholds that require each insight to represent a meaningful diversity of users and inputs. This requirement guards against identifying an individual's specific usage patterns. It is relevant to sharing, because Anthropic may share aggregate, privacy-preserving insights about how its AI systems are being used with external audiences or with the public.